**Case study: the sign-in that isn't in the Activity Feed**

An administrator of a Claude Console organization knows that a colleague signed in on Monday and was added to a group that afternoon. She queries the Compliance API's Activity Feed and finds her organization's activity, but neither of those two events.

Her organization is a linked organization: it sits beneath a Claude Enterprise parent organization, which centralizes identity for the organizations under it. Its Compliance API came on when it accepted the Enterprise Frontier Safeguards (EFS) and Enterprise Data Controls terms, which also started activity recording and left it unable to turn the API off itself. That enablement didn't spread to the parent or to the sibling organizations, and the parent's Compliance API is still off.

Sign-ins and group changes belong to the parent organization. While the parent's Compliance API is off they aren't recorded, even when the person involved is a member of the linked organization. No other query will surface them.

She has no wider view through other Compliance API endpoints either. Besides `GET /v1/compliance/activities`, which includes Access Transparency events, a credential restricted to her organization can use `GET /v1/compliance/review/items/{item_id}` for flagged messages and the endpoints under `/v1/compliance/transparency_log/`, `/v1/compliance/review/cases` and `/v1/compliance/review/notices`. Nothing else works until the parent acts, and those endpoints work only with such a restricted credential.

If the parent turns on the Compliance API, two things change. Activity recording starts for every linked organization under it, and a key for the parent organization can read her organization's activities, including the ones recorded earlier.